**Do I have to track injection defaults myself?**

*I sent only `{"header": true}` when creating a Claude Managed Agents environment-variable credential, then a colleague updated it. I'm trying to work out the current state from the history.*

Read it from the API response instead. The response always returns both fields of `injection_location` with their resolved values, however little the request specified. After your create call, it would have shown:

```json
"injection_location": { "header": true, "body": false }
```

`header` and `body` tell you whether the real secret replaces the sandbox placeholder in each part of an outbound request. Checking the resolved values beats reconstructing them, because API creation, Console creation and updates all treat unspecified fields differently.